Priya has ten minutes before a hands-on session starts. She cloned Anthropic's Agent SDK workshop repository (anthropics/agent-sdk-workshop) on a borrowed laptop, launched the demo, and got a wall of error text that she can't interpret. Her instinct is to paste each line into a search engine and work through the results one at a time.

The workshop ships a diagnostic command that should come before any of that:

```bash
./workshop check
```

It is the first thing to run when something goes wrong in the workshop, because it automatically catches most of the common problems. Priya can also use it to confirm that her Anthropic API key is set, for example after editing the `.env` file that holds `ANTHROPIC_API_KEY`. It catches most problems rather than all of them, so some symptoms will still need a manual look.